**Q: I made my Claude Code hook auto-accept everything from an MCP server, thinking it would open the login page without my clicking. Now the browser never opens. What broke?**

Nothing broke; that is what `accept` does here. The login request is a URL-mode elicitation: the MCP server asks for input with `"mode": "url"` and a `url` field, a form of request used for browser-based authentication. When your `Elicitation` hook returns `accept` for such a request, Claude Code skips the dialog, and as a result the URL never opens.

To get the login page back, have the hook check the `mode` field in its input. When the value is `url`, print no output and exit with code 0, so that the request goes to the dialog rather than being answered by the hook.